Because certain jurisdictions forbid limiting or excluding liability for incidental or consequential damages, one Anthropic promotion's liability waiver may not bind everyone who entered. Subject to that exception, entrants gave up claims against Anthropic and held it harmless for liability connected with taking part, or with accepting, using or misusing a prize. They also agreed to the rules and to the finality of Anthropic's decisions. The act of entering the Claude 4 Invite Sweepstakes in 2025 triggered these terms.